Three volunteers have kept the animal shelter's adoption-class spreadsheet over two years. Some satisfaction cells are blank, dates appear in several styles, and one row shows 4,000 attendees where 40 seems likelier. Tom, the treasurer, has been scrolling row by row to catch errors before he dares to make a chart.

The Claude app includes this kind of check when it visualizes program data. Given an uploaded XLSX or CSV file, Claude identifies missing values, inconsistent formats and outliers (values far from the rest), then suggests fixes before it creates the visualizations. Tom can upload the spreadsheet, ask for the charts he needs, and look over the proposed fixes for the blanks, the mixed dates and the odd attendance figure. Complete data still pays off, since fuller files give richer analysis and visualizations.